**My custom tool in Claude Managed Agents needs a file path as an argument. Where do I declare that, and how do I make it mandatory?**

Arguments belong in the tool's `input_schema`. Define each one under `properties`, then list the mandatory names in `required`. This TypeScript entry, placed in the `tools` array of `client.beta.agents.create`, defines a `run_tests` tool with one required string:

```typescript
{
  type: "custom",
  name: "run_tests",
  description: "Run the test suite",
  input_schema: {
    type: "object",
    properties: {
      test_path: { type: "string", description: "Path to test file" },
    },
    required: ["test_path"],
  },
  permission_policy: { type: "auto" },
}
```

Notice the two `description` fields. The outer one, "Run the test suite", describes the tool, and the inner one, "Path to test file", describes the `test_path` argument.